**Questions and answers: rule files for the security-guidance plugin**

These answers concern the files that customize the security-guidance plugin in Claude Code, which checks Claude's code changes for vulnerabilities during a session.

**Some machines on our team lack PyYAML. Can we still use custom patterns?**
Yes. Use `.claude/security-patterns.json`, which works on any Python install. The `.yaml` and `.yml` versions share its schema but need PyYAML to be importable, and the plugin leaves that install to you.

```json
{
  "patterns": [
    {
      "rule_name": "tenant_unfiltered_query",
      "regex": "\\.objects\\.all\\(\\)",
      "paths": ["**/src/tenants/**"],
      "reminder": "Multi-tenant code must filter by org_id."
    }
  ]
}
```

**Why does the `paths` glob start with `**/`?**
The glob is tested against a file's full path, and the prefix lets a project-relative pattern match. `paths` is optional and restricts the rule to matching files. `exclude_paths` is also optional, lists globs to skip, and follows identical matching.

**How many pattern rules can we define?**
Up to 50 custom rules are loaded for the per-edit check.

**One regex rule never produces a warning. What else could explain it?**
The plugin skips any regex that looks prone to catastrophic backtracking. A simpler expression or a `substrings` list is the alternative.

**Where do we describe rules that a regex can't express?**
Create `.claude/claude-security-guidance.md` in the project and write the threat model and review checklist in everyday language, for instance "All routes under `/admin` must call `require_role("admin")` before any database read." The model-backed end-of-turn and commit reviews read it as added context together with the built-in vulnerability checklist.

**Can that file tell the reviewer to ignore a class of vulnerability?**
No. Findings in that class are still reported, because the guidance only adds to what the reviews check.